**Worked example: an email export arrives mid-investigation**

Suppose an employment counsel has an investigation open in the Employment Counsel plugin (employment-legal), from Anthropic's GitHub repository anthropics/claude-for-legal, and an email export has just been delivered. The plugin's `investigation-add` skill is intended for this moment, since it is meant to be used when new evidence, interview notes or document productions arrive for an open investigation.

The lawyer enters the command with the matter's name, or its slug, and attaches the file:

```
/employment-legal:investigation-add [matter name]
[attach email export]
```

The skill handles the batch by running it against the documented pull criteria. It surfaces the items that are significant, and it logs every item reviewed so that coverage can be verified.

When processing ends, the skill's instructions have Claude display the surface ratio together with the list of surfaced items. If the email export covers an item on the sources checklist, Claude is also told to prompt the lawyer to update the checklist.

Later the lawyer finishes an interview on the same matter. The same command applies, this time with pasted text in place of an attachment:

```
/employment-legal:investigation-add [matter name]
[paste interview notes]
```

The closing instructions are unchanged for the notes: Claude is to show the surface ratio and the surfaced items, and to raise the sources checklist only if the notes cover one of its items. As with all output from the plugin, the README describes the result as a draft for attorney review and not a legal conclusion.